**Q: A colleague mentioned that Claude sat in on her meeting and took notes. What is that, and does it leave any record an admin can look up?**

That is the Claude Meetings assistant, which joins a meeting on a member's behalf as a separate participant and writes its notes to a Claude project. The Claude Compliance API logs it in `GET /v1/compliance/activities` with types that include these:

- `meeting_assistant_started`: the assistant was started for a meeting.
- `meeting_assistant_stopped`: a member or the service stopped it.
- `meeting_assistant_access_failed`: a request to start or stop it was refused.
- `meeting_notes_distributed`: its notes were distributed after the meeting, or could not be.

Because that last type covers both outcomes, its presence alone doesn't confirm that the notes went out.